Before his company adds a new connection to Claude, an IT administrator likes to skim what it can call and sort the list into groups. The Navan plugin's page in the Claude marketplace shows 24 long tool names, and he wants a quick way to read them.

The start of each name, its prefix, does the sorting. Four prefixes appear:

```
company___user_
expense___admin_
expense___manager_
expense___user_
```

Most of the listed tools, 18 of them, begin with `expense___admin_`. Three begin with `expense___manager_`, two with `company___user_`, and one with `expense___user_`. What follows the prefix names the operation, as in `expense___admin_readCard` or `expense___manager_searchTransactions`. Some operations occur under two prefixes: `searchTransactions`, `getTransactionDetails` and `updateTransaction` are each listed in both an admin and a manager version, so the full name is needed to tell them apart.